Work that can be handled offline runs at 50 percent cost through batch processing on Anthropic's Messages API. An application using prompt caching faces a different set of design tasks: keeping the prefix stable, placing breakpoints, and auditing for anything that silently invalidates the cache. Guidance on batches and on all three caching tasks reaches Claude through the open-source Agent Skill called `claude-api`.